**Briefing: how the Zoom plugin's files are laid out**

Among the partner-built plugins in the `anthropics/knowledge-work-plugins` repository is a Zoom plugin for Claude. Its README says it helps choose the right Zoom surface, shape implementations, debug failures, and route into the right Zoom references "without making the user read the whole doc tree first."

Configuration is kept in two files. `.claude-plugin/plugin.json` is the plugin manifest, and `.mcp.json` defines the bundled Zoom MCP connectors. Before those MCP servers are used, bearer tokens must be exported for the Zoom surfaces Claude should use:

```bash
export ZOOM_MCP_ACCESS_TOKEN="your_zoom_user_oauth_access_token"
export ZOOM_DOCS_MCP_ACCESS_TOKEN="your_zoom_docs_mcp_access_token"
export ZOOM_WHITEBOARD_MCP_ACCESS_TOKEN="your_zoom_user_oauth_access_token"
```

Slash workflows are implemented as skills under `skills/`. `/start` takes a Zoom app idea and routes it to the right product and build path, `/setup-zoom-oauth` chooses the auth model, scopes and redirect flow, `/build-zoom-meeting-app` builds an embedded or managed meeting flow, and `/build-zoom-bot` builds bots, recorders and real-time meeting processors.

Not every reference file in the plugin carries content of its own. In the webhooks skill, `skills/webhooks/references/signature-verification.md` has a heading, one sentence and a link. The sentence says that the material on URL validation and request signature verification lives in `verification.md`, and the link points there. Anyone who opens `signature-verification.md` for those two topics needs to continue to `verification.md` to read them.